Marta runs a small bakery website and wants to understand two things: what visitors do once they arrive, and how her pages show up in Google's search results. She has accounts for both kinds of data but does not know how to get useful work out of them.

A plugin in the Claude plugin marketplace addresses this pairing. It is called Analytics & Search Console Skills, and it comes from Automations.app. According to its listing, it offers 20 practical skills for using Google Analytics 4 (GA4) and Google Search Console. Those skills span setup, reporting and diagnosis, so one plugin covers both of Marta's tools. She can find it at claude.com/marketplace/plugins/analytics-search-console-skills-automations-app.